On Claude Platform on AWS, the beta Create Skill Version method is reached through a host that includes the AWS region. The request posts multipart form-data, authenticates with `$ANTHROPIC_AWS_API_KEY` as a bearer token and sends the workspace ID in the `anthropic-workspace-id` header.

```bash
curl https://aws-external-anthropic.$AWS_REGION.api.aws/v1/skills/$SKILL_ID/versions \
    -H 'Content-Type: multipart/form-data' \
    -H 'anthropic-version: 2026-10-21' \
    -H "Authorization: Bearer $ANTHROPIC_AWS_API_KEY" \
    -H "anthropic-workspace-id: $ANTHROPIC_AWS_WORKSPACE_ID" \
    -F 'files[]=@/path/to/file'
```